**Q: How do I point the AI at one specific piece of a Figma design to get code for it?**

The Figma MCP server, offered as the Figma connector in the Claude marketplace, gives you two ways to indicate the part of a design you want. You can select a frame in Figma, or you can provide a node URL. Either way, an AI agent takes that design and turns it into code. The connector's listing calls this feature "Generate code from selected frames or nodes." As an example, if you wanted code for a settings screen, you could select that screen's frame in Figma or hand over its node URL.